Tracing a family line back to a village in another country, a genealogy agent learns that the records sit in a regional archive it has no tool for. Nobody could have listed that archive when the conversation started. The developer's first fix rebuilds the `tools` array, which invalidates the prompt cache for the entire conversation.

Claude Platform's Messages API lets the agent gain the tool without that edit. The application appends a message with `role: "system"` whose `content` holds a `tool_addition` block, and the block carries the tool's whole definition by value. From that position onward, a supported model such as `claude-opus-5-6` can call it like any tool declared in `tools`.

Defining tools in a message is in beta. The request needs the `inline-tools-2026-09-15` beta header, which the Claude API, Claude Platform on AWS, Claude Models on Google Cloud (Anthropic managed) and Microsoft Foundry accept.